**What's the risk in taking skills from an MCP server I don't know much about?**

Anthropic's announcement of Skills over MCP, the beta feature that lets an MCP server deliver skills alongside its tools, names two reasons for care: "A server can change its skills at any time, and a skill can direct Claude to run code, so use servers you trust." In Claude Code's default auto mode and in bypass mode, a changed skill can also load without asking, unless an ask rule or the connector's Ask setting applies.